**A friend told me the Claude Academy lesson on AI roles is just a seven-minute video. Is that all the time I need?**

Seven minutes covers only the video. The Claude Academy lesson "AI roles as Delegation outcomes", lesson 7 of the course "AI Fluency for Creative Work", takes 30 minutes in total. Its 7-minute video names the five shapes a Delegation decision tends to take: No AI, Consultant, Tool Builder, Co-Creator and Medium. The lesson also contains key takeaways, an exercise called "Where Your Practice Actually Sits" and reflection questions, so set aside the full half hour.